**A diagram link that will not post**

Ingrid writes technical guides for a small team. She asks Claude Code to sketch a workflow and add it to a pull request description. Claude builds a link to a public diagramming site with the whole drawing encoded inside the address, and the post is blocked.

The block comes from auto mode, the Claude Code permission mode in which a classifier model reviews actions in place of a person. In Claude Code v2.1.261 and later, the classifier by default blocks posting or writing a link to a public paste, diagram, or data-sharing service when the URL itself carries the shared content. The rule covers messages, PR or issue text, documents, and anywhere else the link will be opened or fetched.

The exception is a service that the user named. If Ingrid wants that link, she tells Claude which diagram service to use.